**The Claude Code GitHub repository as the place for screen reader issues**

The Claude Code GitHub repository takes reports when something in Claude Code doesn't work with a screen reader or terminal. Open an issue at https://github.com/anthropics/claude-code/issues and mention the screen reader in the issue's title. The report should also state the operating system, the terminal application, and the name and version of the screen reader.